**Process settings in `agent-proxy.service`**

The systemd unit for Claude Code's self-hosted Agent Proxy (public beta) on a Linux VM declares `Type=simple` and starts after `network-online.target`. It also sets `NoNewPrivileges=yes`, `KillMode=mixed`, `OOMPolicy=continue` and `TimeoutStopSec=30`. Restarts are governed by three lines: `Restart=on-failure`, `RestartSec=5` and `RestartPreventExitStatus=78`. The excerpt below shows these directives in their sections.

```ini
[Unit]
Wants=network-online.target
After=network-online.target

[Service]
Type=simple
NoNewPrivileges=yes
KillMode=mixed
OOMPolicy=continue
TimeoutStopSec=30
Restart=on-failure
RestartSec=5
RestartPreventExitStatus=78
```